Ten to twenty times a day is how often a new hire turns to the AI assistant inside Notion, the collaborative AI workspace, by the account of Notion co-founder Simon Last. He singled out onboarding as the area where the assistant has been especially valuable, and reported: "We get consistent feedback that it's amazingly useful for the first few weeks." The AI features behind that usage in Notion run on Anthropic's Claude.